A filename or subject line containing "revised," "updated," or "rev 2" suggests that a request for quotation is a new version of one already received. Two other clues point the same way: a repeat of the same customer and part within a short window, and a customer reference that has been seen before. These checks come from customer-inquiry-intake, a Claude for Manufacturing skill that links revisions through `supersedes_rfq` instead of duplicating them.